Some advisory firms judge compliance and risk tolerance for a whole household, and others judge them account by account. For that reason a portfolio review in Claude for Financial Advisors accepts either subject and keeps to the one the advisor named, which becomes what the drift denominator, the flags and the memo are about. A request about "the Harringtons" covers the household and is not silently narrowed to one account, while a request about "The Harrington IRA" is not silently widened. Anthropic's `portfolio-rebalance-review` skill calls this taking the advisor's grain literally.